Changing records, as opposed to reading them, has its own skill in the Windsor.ai for Finance plugin for Claude. New Stripe customers and subscriptions, and QuickBooks Online transactions that are created, imported, updated, recategorized, voided or deleted, are made as confirmed changes through Windsor.ai. The skill responsible is `finance-manage`.